**Pausing organization events while a receiver is rebuilt**

Taking a receiver down for a rebuild may call for a pause in Anthropic's organization webhook deliveries (Claude API, beta) without deleting the endpoint. A pause isn't a queue: whatever Anthropic skips during it is gone, so plan to catch up on missed events when you resume. The switch is the endpoint's `state` field, changed with `POST /v1/organizations/webhooks/{webhook_endpoint_id}`. Set it to `disabled` to pause, then send this body to restart deliveries:

```json
{"state": "enabled"}
```

That body also works on an endpoint that Anthropic turned off itself.